**How does Google know which subscription my project's Claude usage belongs to? There's a long `cloudpartnerservices.goog` name in our runbook that gcloud claims doesn't exist.**

That name is the answer to your first question. `anthropic-managed-claude.cloudpartnerservices.goog` is the Marketplace service that attributes a project's usage of Claude Models on Google Cloud (Anthropic managed) to your subscription. Each project that calls the product has to enable it, alongside `claude.googleapis.com`.

When `gcloud services enable` can't find it, look at which account is running the command. Run it again as the account that completed the Marketplace purchase:

```bash
gcloud services enable claude.googleapis.com \
  anthropic-managed-claude.cloudpartnerservices.goog \
  --project=my-project-id
```

Substitute your project ID for `my-project-id`. The other route is to contact your Anthropic account representative.